About 20% of students nationwide are chronically absent, meaning they miss over 10% of school days, according to a claim quoted in Anthropic's case study on the education company Panorama. The pandemic, the case study says, worsened the challenges that districts already faced in supporting struggling students. The figure comes from John Kennedy, former founder and CEO of the Panorama-acquired company Mesa, who said that this level of absence makes coordinated support even more crucial.